**Persistent subagent threads and follow-up messages**

A persistent thread is what a subagent works in under Claude Managed Agents (beta). A subagent is an agent that receives a delegated task, and its session thread, the event stream with its conversation history, stays available until you archive it. The subagent therefore retains everything from its previous turns, and the delegating agent can message it again later. Threads of a workflow run differ: the agent can't send them follow-up messages.